Someone who wants Claude to work with their Outlook email, SharePoint content, OneDrive files or Teams conversations can do so on any plan, whether Free, Pro, Max, Ultra, Team or Enterprise. Access is delegated by the user, and Anthropic hosts the integration. An administrator checking who publishes the applications will find them tied to Anthropic's verified Microsoft Partner Network account, the result of Microsoft's publisher verification process. The feature that provides this access is Claude's Microsoft 365 connector.